Many QuickBooks users never set the "1099 eligible" flag, so a vendor list filtered on that tag alone can silently miss contractors, an outcome judged worse than flagging too many. That reasoning comes from tax-season-organizer, a skill in Anthropic's small-business plugin. To avoid the gap, it directs Claude to start from all vendors paid USD 600 or more, mark each as eligible per QuickBooks or flagged by category heuristics, and leave the final decision to the accountant.